**Decision guide: file or HTTP read-back when testing a Claude Code self-hosted environment**

Testing a Claude Code self-hosted environment (public beta on Team and Enterprise plans, where cloud sessions run on your own runner image) means reading Claude's replies from a script. A capture Stop hook on the test runner hands over each turn's final message. How it delivers that message depends on one question: can the CI job and the runner share a filesystem?

**Same machine: use the file.** Claude Code's example test script is built for this case. It runs on the host where the runner runs, from a git checkout of the target repository. The runner must have been started with the capture hook installed and `E2E_REPLY_DIR` exported, and the host needs `jq` and a claude.ai sign-in through `claude auth login`.

**Separate infrastructure: use a POST.** With a persistent Kubernetes fleet, or any runners whose disk the CI job can't see, replace the hook's file write with a POST to an endpoint that your test driver listens on. Set `E2E_REPLY_URL` on the runner to that endpoint. The variant hook derives `$sid` by changing the `cse_` prefix of `CLAUDE_CODE_REMOTE_SESSION_ID` to `session_`, then sends the reply:

```sh
jq -r '.last_assistant_message // empty' | \
  curl -fsS -X POST --data-binary @- "$E2E_REPLY_URL/$sid" >/dev/null 2>&1
```

It does nothing if the URL or the session ID is empty, and it exits 0 in every case.

**Choosing the receiver.** Anything works that accepts the POST and keeps the reply until the test asks for it. A small HTTP listener inside the CI job qualifies, and so does a webhook receiver you already operate. The hook executes on your infrastructure, so only your runners need to be able to reach the endpoint.